**Worked example: a suspected fraud ring goes to a human**

This walkthrough follows one risky payment through the tools of the Claude Cookbook's Python fraud review agent, built on Claude Managed Agents and MongoDB Atlas. The agent has six custom tools: `verify_mandates`, `get_transaction`, `hybrid_search_similar_frauds`, `detect_fraud_ring`, `record_decision` and `escalate`.

The review opens with `verify_mandates`, given the `transaction_id`. It validates the signed AP2 (Agent Payments Protocol) Checkout and Payment Mandate JWTs. A result of `valid=false`, `constraints_satisfied=false` or `double_spend_detected=true` calls for rejection on the spot, according to the tool's description. Suppose all three checks pass.

After `get_transaction` and `hybrid_search_similar_frauds` supply the record and earlier decided cases, `detect_fraud_ring` is called with an `account_id`. Its handler follows sender-to-recipient links with MongoDB's `$graphLookup`, using a default `max_depth` of 4, and returns a ring summary covering circular-flow, mule or layering patterns. In the cookbook's seed data, a traversal from `ACC-RING-A` gave this:

```
network_size=4 circular_flow=True suspicious=True
```

A fraud ring is one of four situations that `escalate` is meant for, along with medium-confidence, high-value and structuring cases. The tool hands the final decision to a human reviewer. An input for a ring case could be:

```json
{"transaction_id": "txn-review-ring", "recommended_decision": "reject",
 "reason": "Circular flow of funds detected"}
```

Those three fields are required, and `confidence` may be added.

Once the human answers, `record_decision` writes a document to `transaction_decisions` and an event to `audit_events`. Because the case was escalated, the event is `escalated_to_human` with severity `warning`, and it stores the human's decision beside the agent's recommendation. A case that was not escalated logs `decision_stored`.